At a shared sequencing facility, a coordinator receives samples from four labs in one week: human tissue, mouse liver, yeast cultures and fruit flies. He wants to know which reference name goes with each organism. The nextflow-development skill in Anthropic's bio-research plugin, which runs nf-core bioinformatics pipelines, lists five common reference genomes. GRCh38 is the human genome, and GRCh37 is marked as legacy. GRCm39 is for mouse, R64-1-1 is for yeast, and BDGP6 is for fly.

These names fill the genome placeholder in the skill's commands. For the fly samples, the coordinator would check availability like this:

```bash
python scripts/manage_genomes.py check BDGP6
```

He would then pass `--genome BDGP6` to the pipeline run. The choice of reference is also one of the items that the skill tells Claude to confirm with the user before running.